**Filling `messages` without writing the prompt in your own code (Python)**

The `messages` argument of a Claude request can come entirely from a Model Context Protocol (MCP) server. Prompts call for a self-managed MCP client, since the `mcp_servers` parameter suits cases needing only tool support. With an initialized session `mcp_client` and an `AsyncAnthropic` instance `client`, fetch the prompt, convert its entries one by one, and send the list:

```python
from anthropic.lib.tools.mcp import mcp_message

prompt = await mcp_client.get_prompt(name="my-prompt")
converted = [mcp_message(message) for message in prompt.messages]
response = await client.beta.messages.create(
    model="claude-opus-5-6", max_tokens=1024, messages=converted
)
print(response)
```

The per-entry converter is `mcp_message`.